The `Upload` method on `client.Files` adds a file to the Files API from the Claude API Go SDK (1.65.0 or later, no beta header). Its arguments are a context and an `anthropic.FileUploadParams` struct. Its two return values are the file's metadata and an error. Neither `New` nor `Create` is the name of this method.

```go
meta, err := client.Files.Upload(ctx, anthropic.FileUploadParams{
    File: anthropic.File(f, "upload_me.txt", "text/plain"), // f is an open file
})
if err != nil {
    log.Fatal(err)
}
```